Before sending 300 scanned receipts to Claude in one call, check which model will receive them. A total of 300 is over the cap of 100 that applies on the Claude API to models with a 200k-token context window, but within the cap of 600 for all other models, provided the request size limit is not hit first. Uploading them through claude.ai would take at least 15 messages, since that app takes 20 images per message at up to 10 MB apiece. These numbers are Claude's maximum image counts.